The `view` parameter on memory list endpoints in Claude Managed Agents (beta) takes `"basic"` or `"full"` and controls whether the `content` field is populated. A memory is a text document in a memory store, and `content` holds its text. Retrieving a single memory with GetMemory defaults to `view="full"`:

```
GET /v1/memory_stores/{memory_store_id}/memories/{memory_id}
```